`platform.claude.com/keys/api-keys` is the address of the API keys page in the Claude Console. After signing in, or creating an account if you have none, open that page and click **Create key** to make a Developer API key, the secret that lets code call Claude. The dialog may begin by offering other ways to connect. In that case, click **Somewhere else**, and you move on to giving the key a name and choosing its settings.